# Glossary: terms for multi-agent work in Claude Managed Agents (beta)

**Multiagent orchestration.** The coordination of several agents inside a single Claude Managed Agents session. The agents can run in parallel, each with an isolated context, which helps improve output quality on complex work and can also reduce the time to completion.

**Subagent.** An agent that receives a task from the agent the session runs and reports back to it. Each subagent works in its own session thread, which you can list and stream. Delegation stops at one level. Subagents fit when the delegating agent should follow up after reading a report, or when it needs specialists from your list, each with its own system prompt and tools.

**Workflow.** A program, authored by the agent, that runs many agents in phases and merges what they produce. It defines its agents itself or picks them from a list that you give it.

**Workflow run.** One background execution of a workflow on the server. You follow a run phase by phase, and each of its threads is readable.

**Advisor.** A model that the session's primary thread asks for guidance in the middle of a turn, such as when planning an approach or reviewing a result. The primary thread goes on doing the work. It is the only thread that can consult the advisor, and consultations are billed at the advisor model's rates. Amazon Bedrock has no advisor models.

**`inline_agents`.** The setting for agents that the agent or a workflow defines itself. With the `multiagent_20261001` type of the agent's `multiagent` block, `subagents` and `workflows` both start enabled, and each carries its own `inline_agents` setting, also enabled. That type is unavailable on Amazon Bedrock.